**Prompt injection and data exfiltration** are the most significant risks of using skills in Claude. Prompt injection allows Claude to be manipulated into executing unintended actions. Data exfiltration is caused by malicious package code or by prompt-injected data leaks. Packages come into play because a skill may include third-party packages and software, or instruct Claude to install them, for use when completing a task. Anthropic has implemented several mitigations for these risks.